The `briefing` skill belongs to the Supermetrics Ads & Marketing Analytics plugin in the Claude marketplace and produces a weekly cross-channel marketing briefing. The briefing gives the one priority to fix this week, what is working and what to ignore. It draws on ads, GA4 (Google Analytics 4), Search Console and a store or CRM (customer relationship management system). Asking for a "weekly briefing" is one of its listed uses.